**Q: I have a working `roll_dice` tool and a UI resource. How does Claude know the two belong together?**

The tool has to name the resource. With the JavaScript MCP Apps SDK (`@modelcontextprotocol/ext-apps` 1.x), replace `server.registerTool(` with `registerAppTool(server,`, so the arguments become the server, the tool name, a config object and the handler. Then add a `_meta.ui.resourceUri` entry to the config, beside `title`, `description` and `inputSchema`. It tells the host which resource renders the tool. A host that supports MCP Apps reads that field when it calls the tool, fetches the resource, and shows its HTML in a sandboxed frame. This is the config, with `DICE_UI` set to `'ui://quickstart/dice'` and `z` imported from `zod`:

```js
{
  title: 'Roll dice',
  description: 'Roll `count` dice with `sides` sides each. Returns each roll and the total.',
  inputSchema: {
    sides: z.number().int().min(2).max(100).describe('Number of sides per die (2-100)'),
    count: z.number().int().min(1).max(10).default(1).describe('How many dice to roll (1-10)'),
  },
  _meta: { ui: { resourceUri: DICE_UI } },
}
```